Strict tool use is the structured outputs feature on the Claude API that is enabled with `strict: true` on a tool. It guarantees schema validation on tool names and inputs, so it is the feature to use when invalid tool inputs break an application. The other structured outputs feature, JSON outputs (`output_config.format`), does not solve that problem, because its response schema does not apply to tool calls.